**Q: I'm already chatting with Claude about our quarterly report. Can I get an animation from here, or do I have to go somewhere special?**

You can stay where you are. With Claude Motion, in beta on Team and Enterprise plans, you can request an animation in any chat. Just ask in plain words, for example: "Turn this quarterly report into a 30-second explainer for our all-hands." Another way to start from a chat is to select "Output" in the message box and choose "Motion." On Enterprise plans, Claude Motion is off until an owner enables it in Organization settings > Artifacts, so check with an owner if it isn't available.